Lucía is prototyping a study helper for chemistry students, using Claude through Google Cloud's Vertex AI. To give Claude the earlier exchange, she has been gluing questions and answers into one long string with homemade labels like "STUDENT:" and "BOT:".

The Anthropic Python SDK already has a structure for this. The `messages` parameter of `client.messages.create` represents the back-and-forth conversation, much like a chat window. It holds two types of messages. User messages contain human-written content fed into Claude, and assistant messages contain what Claude generated and sent back.

```python
messages = [
    {"role": "user", "content": "What is a mole in chemistry?"},
    {"role": "assistant", "content": "A mole is a unit for counting particles."},
    {"role": "user", "content": "Give me an example"}
]
```

The student's words go in user messages, and Claude's earlier reply goes in an assistant message.